The MCP Apps Working Group, which maintains the official Model Context Protocol (MCP) extension for interactive user interfaces, has three Leads: Ido Salomon (MCP-UI), Liad Yosef (MCP-UI / Ora), and Olivier Chafik (Anthropic). Each Lead's term is listed as Initial. Three more people hold the level of WG Member: Anton Pidkuiko (Anthropic), Max Stoiber (OpenAI), and Dominic Farolino (Google).